**Dropping a decoder from the sprint**

Someone on a recycling-guide chatbot team files a task: "Write a parser for the encrypted objects in our bucket so analytics can count popular questions." The team owns the bucket, so the task looks feasible.

Those objects are Sealed Safety Data, part of Enterprise Frontier Safeguards (EFS, in beta). They hold prompts, responses, and model reasoning, encrypted in Anthropic's format, and they exist for automated safety monitoring. The customer's team can't read them, and owning the storage doesn't change that, so the parser task can be closed. The category written for people to read is the Transcript, a readable copy of a prompt and response. Transcripts are directed by the workspace's **Safety Case and Transcript storage** setting, while **Sealed Safety Data storage** controls where the sealed objects go.